**Q: I keep hearing about the Fable models and I'd love to try them in my project. Did ClaudeForFoundationModels ever pick them up, and if so, when?**

It did. ClaudeForFoundationModels (the anthropics/ClaudeForFoundationModels repository) added two Fable models, `claude-fable-5` and `claude-fable-5-1`, in version 0.2.0, released on 2026-09-09.

Be aware that 0.2.0 also contained a breaking change: it adopted Xcode 27 beta 5 and began replaying assistant turns as the API sent them. A project coming from 0.1.4 takes on that change together with the two models. Fable 5.2 was not part of 0.2.0. It was added later, in version 0.2.4 on 2026-12-21, alongside Opus 5.6 and Sonnet 5.6.